Priya runs a small online ceramics shop, and she already keeps her product photos and short glazing videos in Cloudinary. She drafts her listings in Claude and dislikes breaking off every few minutes to handle a picture somewhere else. She wonders whether the media work can happen where she is already typing.

The Cloudinary plugin, listed in the Claude plugin marketplace on claude.com, covers this need. It brings Cloudinary's media management platform into Claude, so a user can upload, organize, transform and optimize images and videos through natural conversation without leaving the chat. Priya installs the plugin, authorizes via OAuth to connect her Cloudinary account, and then states each task in ordinary words. One request that the plugin's listing gives as an example is "Upload this image to my Cloudinary account".